**Giving Claude an already uploaded PDF**

After a PDF has been stored with the Files API, a Claude API request still has to tell Claude which stored file to read. The request does so by carrying the file ID, the identifier returned at upload, in a `source` object whose `type` is `"file"` and whose `file_id` is that ID. The `source` sits inside a content block whose own `type` is `"document"`, which is why it is called a document block. A Python example:

```python
{"type": "document", "source": {"type": "file", "file_id": file_id}}
```